The Common Room watchlist skill uses three tools for writes the seller has approved. `commonroom_update_object` updates a moved champion's title and company, or adds contacts or accounts to a segment. `commonroom_create_object` creates the champion, and it adds a note on an account that lost a champion (objectType Note, organizationId), saying only what the data shows, with dates. `commonroom_create_segment` creates a segment if one is needed. The skill also saves the champion's new company if it isn't in Common Room.